Four credential arrangements beyond a local sign-in all lead to a Google access token for Claude Models on Google Cloud (Anthropic managed). A workload hosted on Google Cloud can act as the service account attached to it. A process with a key file points `GOOGLE_APPLICATION_CREDENTIALS` at that file. An identity can impersonate a service account, or use Google's Workload Identity Federation. In each case the caller must have `roles/claude.user` on the project. The beta SDK clients accept all four because each one is served by Application Default Credentials.